A marketing manager at a small outdoor clothing company has noticed customers saying they found competitors by asking a chatbot for recommendations. She wants to know whether her own brand shows up in those answers at all, and she already does much of her daily work in Claude.

The Claude marketplace on claude.com lists a plugin called Peec AI for this purpose. Its listing describes it with the line "Analyze your brand's visibility across LLMs." LLMs are large language models, the kind of AI system behind chat assistants. Visibility here refers to how present a brand is across those systems.

To use it, she opens the Peec AI listing at https://claude.com/marketplace/plugins/peec-ai and selects "Add to Claude," which opens in a new tab.